**List Workspace Members: where does the Workspace go in the request?**

*Query string or body? Can't figure out how to tell the Claude API which Workspace's members I want.*

Neither one. The Workspace is identified in the URL path. The List Workspace Members endpoint has a single path parameter, `workspace_id`, a string holding the ID of the Workspace whose members you want back. It sits between `workspaces` and `members`:

```
GET /v1/organizations/workspaces/wrkspc_01AbCdEfGhJkLmNpQrStUvWx/members
```

Here `wrkspc_01AbCdEfGhJkLmNpQrStUvWx` is an example value, so substitute your own Workspace's ID. The query string on this endpoint serves a different purpose: its parameters, `after_id`, `before_id` and `limit`, control pagination.